**Decision guide: what to bring to Claude identity or business verification**

When Claude shows a prompt asking you to confirm who you are, three questions settle what you need.

**Are you verifying yourself or an organization?** An individual needs two things: a valid government-issued photo ID, physically in hand, and a phone with a camera in case a live selfie is requested. Someone verifying on behalf of an organization needs both of those and three more details, namely the organization's legal name, address, and business registration number. Business verification therefore still involves a personal ID.

**Did a government issue the document?** Passports, driver's licenses, state or provincial ID cards, and national identity cards are common acceptable choices, and IDs from most countries work. An employee badge, student ID, library card, or bank card is a non-government ID and is not acceptable.

**Is it the original, and is it in usable condition?** Only the original physical document counts. A scan of a passport, a photocopy, a screenshot, or a photo of a photo will not do. A mobile driver's license is likewise excluded, along with other digital or mobile IDs, and a temporary paper ID is not acceptable. The original must be undamaged, clearly legible, and not expired, and it must include a photo of you.

As an illustration, consider a person who has a mobile driver's license, an expired national identity card, and a current passport in good condition. The passport is the only one of the three that meets the requirements.